An operations manager is setting up a new teammate to run balance checks and wants a list of what must be in place beforehand. For the `tres-asset-balance-validation` skill in the TRES Finance plugin for Claude Code, which validates TRES wallet balances against DeBank, there are three prerequisites.

First, the user needs TRES Finance access, authenticated via `get_viewer`. Second, the user needs a DeBank API key; the skill says a free key is available at cloud.debank.com. Third, at least one `0x...` EVM wallet must be tracked in TRES, since only EVM-compatible wallets are supported.

The skill's first step is authentication: it calls `get_viewer` to confirm the organization name. Fetching wallets and balances from TRES comes after that, as the second step.